`api.anthropic.com` and the tunnel edge are the two destinations that a Kubernetes cluster must be able to reach when it runs Anthropic's MCP tunnel Helm chart, part of the MCP tunnels research preview on Claude Platform. Both connections are outbound from the cluster. The API host is reached on port 443 over TCP. The tunnel edge uses port 7844 and needs both TCP and UDP allowed.